After installing Anthropic's Commercial Counsel plugin, a paralegal looks for a way to start the confidentiality-agreement sorter directly and cannot find a command of its own for it.

The nda-review skill in the `commercial-legal` plugin of the claude-for-legal repository is not meant to be called by the user. Its front matter says so:

```yaml
name: nda-review
user-invocable: false
```

The entry point is the review command instead. The `/commercial-legal:review` command loads nda-review when it detects a non-disclosure agreement (NDA). The paralegal therefore runs `/commercial-legal:review` on the incoming document, and once the NDA is detected, the skill's instructions for sorting it into GREEN, YELLOW or RED come into play.